**Four assumptions to drop when porting an older Claude integration to Claude Fable 5.2**

**Assumption: one model string works on every platform.** Five platforms do share `claude-fable-5-2`: the Claude API, Microsoft Foundry, Claude Platform on AWS, Claude Models on Google Cloud (Google managed), and Claude Models on Google Cloud (Anthropic managed). Amazon Bedrock (bedrock-runtime) is the exception and expects `global.anthropic.claude-fable-5-2`. Keep the ID in per-platform configuration.

**Assumption: a million tokens holds three-quarters of a million words.** About 750k words per 1M tokens was accurate for models that predate Claude Opus 4.7, and the estimate of roughly 150k words per 200k tokens has the same ratio. The current tokenizer arrived with Claude Opus 4.7. With it, Claude Fable 5.2's 1M-token context window corresponds to roughly 555k words, or 2.5M Unicode characters. A 700k-word archive that passed the old estimate exceeds the new one.

**Assumption: the application sets a thinking budget by hand.** That describes extended thinking, the manual `budget_tokens` mode found on earlier models. On Claude Fable 5.2, thinking is adaptive and always on: the model chooses how much to think, and the developer steers it with the effort parameter.

**Assumption: Claude Mythos 5.2 is a more capable tier that any account can select.** Claude Mythos 5.2 has the same capabilities, specifications, and pricing as Claude Fable 5.2. It is offered only to organizations that Anthropic has verified through one of its verification programs, such as the Cyber Verification Program. There are two ways to request it: apply to the program that covers your use case, or contact your account team.